A headline with one word picked out in italic, bold or another color is a common sign that a page was generated. Labels set in all caps are a second sign, and typographic labels placed above content that does not need them are a third. These three default treatments are identified as the commonest tells, and marked as things to avoid, by the frontend-design skill in the GitHub repository anthropics/claude-plugins-official.